# Questions and Answers on the Later Phases of Optimization Function Selection

Optimization Function Selection is Skill 3 of the scientific-problem-selection skill in Anthropic's bio-research plugin. It guides Claude and a scientist in defining what success means for a project.

**Must a scientist always pursue the best-scoring project?**
Not necessarily. After the project is compared with two alternatives, Phase 5 asks which would be most impactful if they all work, which has the best risk-adjusted impact, whether the scientist is pursuing the best option and, if not, why. It concedes that there are sometimes good reasons: resources, expertise or timing.

**What if reviewers call deep basic science too narrow?**
Phase 6 labels this "within-category confusion." Basic science is scored on learning and on generality, and these reviewers assume both are required when either suffices. The advice is to admit openly that the work may not be universal, and to point out that its depth of mechanistic insight scores highly on the learning axis.

**What personal questions does Phase 7 raise?**
Claude is to discuss the user's belief system by asking what drives them (discovery, enabling others, solving problems, building things), what would make them proud (a Cell/Nature/Science paper, a tool used by hundreds of labs, a treatment reaching patients, opening a new field), how they want to be remembered, and whose approval matters.

**How is the literature used?**
Phase 8 directs Claude to PubMed for three kinds of search: impact exemplars, examined for framework, axis scores and reasons for success; analogous projects, examined for evaluation, impact and framing; and field expectations, covering how common basic science papers are, whether technology development is valued and what impact is "good enough." The user is asked to suggest benchmark papers, search terms for exemplars, and journals or authors whose framing to emulate.